Adaptive thinking is available on Claude Opus 4.8, and the `enabled` thinking type is not. Code that stopped at the overall thinking flag would miss that difference, since the overall flag is `true`. The per-type detail appears in the Claude Models API record for `claude-opus-4-8`, within `capabilities`, under `thinking.types`:

```json
"thinking": {
  "supported": true,
  "types": {
    "enabled": {"supported": false},
    "adaptive": {"supported": true}
  }
}
```